Kenji's `marketplace.json` lists plugins that live in other private repositories, and Claude's organization marketplace sync (Team and Enterprise plans) skips some of them.

An entry with a `github`, `url` or `git-subdir` source points outside the connected repository. Sync can fetch such a private source in three cases only:

1. A github.com repository with the same owner as the marketplace repository.
2. A repository on the organization's GitHub Enterprise host with its GitHub Enterprise App installed.
3. A `url` or `git-subdir` source on the same GitLab host as the marketplace repository. On gitlab.com it must also share the top-level group or user namespace.

Personal GitHub accounts have a stricter rule. If such a marketplace was added on or after December 10, 2026, a private github.com source must be in the marketplace repository itself, or the plugin is skipped.